**`503` handling rules for Plugins API clients**

`503` is the status that the Plugins API, which manages plugins in Claude Enterprise organizations, usually sends for a temporary failure. The response to it has three parts: retry with backoff, stop at a retry limit that you choose yourself, and retry only when the request is safe to repeat. Reads and served-version changes are safe to repeat. An upload is not automatically safe, since it might have been stored before the error came back.